The Upwork plugin for Claude is described in its Claude marketplace listing as serving two kinds of users. A client uses it to search and hire talent, post jobs and manage contracts. A freelancer uses it to find work, submit proposals and track jobs. One plugin therefore covers both the people who offer work on Upwork and the people who take it on.